**`softDeletePolicySeconds` and `retentionPolicySeconds` in an EFS project**

`constraints/storage.softDeletePolicySeconds` and `constraints/storage.retentionPolicySeconds` are Cloud Storage organization policies to review before setting up customer-owned storage on Google Cloud for Enterprise Frontier Safeguards (EFS, in beta). Their requirements differ in kind. The soft delete constraint may be in force, provided that it allows the value 0. The retention constraint must not apply to the bucket's project at all. Check both before you apply the Terraform setup file.